**I thought Claude only sees a folder once the user attaches it. In our Claude Desktop 3P setup it read a file from a folder nobody attached. How?**

If the folder is on the allowlist, that is expected. In Claude Desktop on third-party (3P), `allowedWorkspaceFolders` controls what users can attach, but in a task in the Claude tab Claude can also read the listed folders without the user attaching them. In Auto mode it can change files there as well, unless the entry's `mode` is `ro` (read-only). A second route exists too: the allowlist doesn't limit local MCP servers, which run as the user. List only folders you are willing to have Claude read.